An analyst at an investment club has loaded Lyft's and Uber's 2021 10-K filings into searchable indexes, but she still scrolls through PDFs whenever a member asks about revenue. She wants to type the question the way it was asked and get an answer.

The Claude Cookbook's LlamaIndex ReAct agent tutorial (published March 2, 2024, in Python) fits. It wraps each filing's query engine, a retrieval (RAG) layer over one index, as a tool and gives the list `query_engine_tools` to a ReAct agent, which alternates reasoning with tool calls. The question then goes in as plain language through `agent.chat()`:

```python
from llama_index.core.agent import ReActAgent
from llama_index.llms.anthropic import Anthropic

llm = Anthropic(model="claude-opus-5-5")
agent = ReActAgent.from_tools(
    query_engine_tools,
    llm=llm,
    verbose=True,
)
response = agent.chat("What was Lyft's revenue growth in 2021?")
```

She passes one sentence and names no tool. The notebook sets Claude Opus 5.5 as its LLM.